**Our Claude Desktop connection signs in through the Microsoft Entra broker. Will Claude Code in the terminal pick up the same sign-in?**

No. The OS identity broker, the operating system's built-in Microsoft sign-in component, isn't available to Claude Code in the terminal. There is a workaround if two conditions hold: your organization manages Claude Code in the terminal from the Enterprise Admin Console, and your connection's sign-in flow is `broker`. In that case an administrator can turn on the switch **Allow Claude Code to sign in with the browser instead of the Entra broker**. Claude Code then signs in through the browser, while Claude Desktop keeps using the broker.